`usage.iterations[]` reports token usage for Messages API responses that use the beta advisor tool, where an executor model consults a stronger advisor model through a separate sub-inference. Each entry's `type` determines its price: `"advisor_message"` entries are billed at the advisor model's rates, and `"message"` entries at the executor model's rates. An advisor entry also names its model:

```json
{
  "type": "advisor_message",
  "model": "claude-opus-5-6",
  "input_tokens": 823,
  "cache_read_input_tokens": 0,
  "cache_creation_input_tokens": 0,
  "output_tokens": 1612
}
```